A designer who occasionally edits code opens her studio's repository in the Claude Desktop **Code** tab. The app stops her with this message: "Git LFS is required by this repository but is not installed." She assumed that having Git on her laptop covered everything.

Git LFS is a separate install, and this repository depends on it. The fix has three parts. She gets Git LFS from git-lfs.com and installs it. Then she runs this command in a terminal:

```bash
git lfs install
```

Finally she restarts Claude Desktop. A missing Git LFS is also one of the possible causes of the `Failed to load session` error in the Code tab, so these steps are relevant when that message appears for a repository that requires it.